Picture a user who signed in to an app with Claude (a beta feature) in March and again in April, approving offline access both times so that the app keeps its access, with only sign-in scopes requested. The April sign-in ended the March tokens, so the app should overwrite what it stored. If the app later unlinks this user by calling `https://auth.claude.com/v1/oauth/revoke`, the value for `token` is the refresh token from the April sign-in or from the latest refresh since: the user's newest refresh token.